Marta maintains an internal dashboard showing what a recipe-planning agent has remembered. Her calls that fetch a single history entry behave differently from her calls that list entries, although she never set any option about the saved text.

The explanation is the optional `view` query parameter, of type `BetaManagedAgentsMemoryView`, which the beta Retrieve a Memory Version endpoint of the Claude API on Amazon Bedrock accepts. It decides whether a `memory` or a `memory_version` (one recorded change to a memory) in the response includes its `content`.

The default depends on the operation. Retrieve operations default to `full`, while list, create, and update operations default to `basic`. Marta's single-version fetch therefore uses `full` unless she overrides it:

```
GET /anthropic/v1/memory_stores/{memory_store_id}/memory_versions/{memory_version_id}?view=basic
```

A redacted version has `content` set to `null` when retrieved.